An invoice total that exceeds the figure an organization saw in its Claude Team plan settings can be explained by tax. For Team plans bought directly on the web, Anthropic works out tax using the organization's billing address and includes it in the invoice total. The smaller number, found in Organization settings > Billing, leaves tax out. That pre-tax figure is called the Projected total.